**Q: Our clinic handles both immigration and housing matters. Am I right that I should write a separate supervisor guide for each? And how long will that take me?**

A: Yes. The legal-clinic plugin in Anthropic's claude-for-legal repository allows multiple supervisor guides, one per practice area, so you would have one for immigration and another for housing. A supervisor guide is the file that configures how the plugin's student-facing skills behave. You author each with `/legal-clinic:build-guide`, which is meant to help a supervisor finish in 5–10 minutes per practice area. When a guide needs revising later, re-run the same command.